**Running, certifying and removing the Kubernetes agent example**

Three chores in Anthropic's claude-cookbooks Kubernetes example for hosting a Claude Agent SDK agent each have a script at the top of the `kubernetes/` directory. The egress proxy terminates TLS from the agent pods, and its self-signed CA (certificate authority) and proxy certificate come from `generate-certs.sh`. A local end-to-end run on kind is the job of `kind-quickstart.sh`. Taking the local setup down again is handled by `teardown.sh`. The steps for deploying to your own cluster call the certificate script like this:

```bash
./generate-certs.sh
```